# Markdown and JSON Output Compared

An MCP tool may be asked for something a person can read or for something a program can process. The Node/TypeScript MCP server guide in the mcp-builder skill (anthropics/skills repository) recommends supporting both through one input parameter, `response_format`. That guide is written for v1 of `@modelcontextprotocol/sdk` and applies only to projects already on v1.

The parameter is declared with Zod, the runtime validation library that the guide uses. A TypeScript enum lists the permitted values, `z.nativeEnum` validates against it, `.default` names the fallback and `.describe` explains the field:

```typescript
enum ResponseFormat {
  MARKDOWN = "markdown",
  JSON = "json"
}

const inputSchema = z.object({
  query: z.string(),
  response_format: z.nativeEnum(ResponseFormat)
    .default(ResponseFormat.MARKDOWN)
    .describe("Output format: 'markdown' for human-readable or 'json' for machine-readable")
});
```

The two formats follow different rules.

| | Markdown | JSON |
|---|---|---|
| Purpose | Human-readable output | Machine-readable output |
| Selection | The default | Requested with `"json"` |
| Shape | Headers, lists and formatting for clarity | Complete, structured data for programmatic processing |
| Metadata | Verbose metadata is omitted | All available fields and metadata are included |
| Consistency | Related information is grouped logically | Field names and types stay consistent |

Markdown carries two further instructions. Timestamps are converted into a human-readable form, and display names appear with their IDs in parentheses. The guide's user-search tool builds each heading that way with `` `## ${user.name} (${user.id})` ``.

Metadata is where the formats differ most sharply: the guide has Markdown leave the verbose parts out, while JSON includes everything available.